An application may lose interest in a Claude reply partway through, for example once it has printed the first chunk of text. With the Anthropic Rust SDK (beta), the way to stop that work is to drop the stream. Unfinished non-streaming requests follow the same pattern, so dropping cancels those too.

```rust
let mut stream = client.messages().create_stream(params).accumulate().await?;
while let Some(event) = stream.try_next().await? {
    if let Some(text) = event.text_delta() {
        print!("{text}");
        break;
    }
}
drop(stream);
```